**No `display` value guarantees update text**

A progress update block, the `thinking` block that holds Claude's note before a tool call (Claude API beta, on supported models such as Claude Opus 5.6), is allowed to be empty. This applies to every thinking `display` value: the default `"omitted"`, and also `"updates"`, `"summarized"` and `"titles"`. When the block has no text, the application should show nothing for it.